Onboarding checks and period closes each have a Claude Managed Agent template in the financial-analysis vertical of Anthropic's `anthropics/financial-services` repository. Parsing onboarding documents, running rules and flagging gaps starts from the steering event `Screen onboarding packet <id>` and belongs to `kyc-screener`, whose workers are doc-reader, rules-engine and escalator (the only one with `Write`). Accruals, roll-forwards and variance commentary start from `Close <entity> for period <YYYY-MM>` and belong to `month-end-closer`, whose workers are ledger-reader, rollforward and poster (the only one with `Write`). The repository states that its agents do not approve onboarding or post to a ledger; outputs are staged for human sign-off.